**List Plugin Shares**

List Plugin Shares is the endpoint in the Claude platform's beta organization Plugins API that applies to member-owned Plugins and returns the shares their owner has given:

```
GET /v1/organizations/plugins/{plugin_id}/shares
```

A share has one of three kinds of recipient: every member of the organization, an RBAC Group, or one member. The results are ordered with the most recently granted share first.